**Where the standalone science app went**

Priya, a marine ecologist, comes back from months of fieldwork and hears that the separate desktop program she used for analyses with Claude is no longer running. She wonders whether she has to find a different tool.

What she used was the standalone Claude Science desktop app, and that app has closed. Claude Science itself carries on: it has moved into Claude, where it is available to turn on. It needs a paid Claude plan and is in beta, and some Team and Enterprise organizations don't have it yet.

Because Priya used the old app, she has a second step. She can bring her earlier work over by going to claude.ai/move-claude-science and adding it to Claude from there.